Out of habit, a developer of astronomy-club telescope-scheduling software routes every coding job to Claude Fable 5.1 and has never checked it against Claude Opus 5.5. He wants a like-for-like data point.

Anthropic's internal agentic-coding benchmark offers one: 370 repository tasks, each graded by the repository's own tests. The released Claude Fable 5.1, alone at `high`, its default effort level, solved 317 tasks for a score of 85.7%. That run took place on October 7, 2026, with one attempt per task. Claude Opus 5.5, alone at its default `medium`, solved 86.6% of attempts on September 19 to 20, 2026, with five attempts per task.

Effort is the per-request level that trades cost for intelligence, so Claude Opus 5.5 reached a similar score from a lower level. His next step is to run both models on his own tasks and compare cost per completed task.